Running out of room in a Claude Code conversation is a separate problem from running out of usage. When the context window, the most text the model can take in at once, has filled up, the choice depends on whether the earlier discussion still matters. To keep going on the same task with a summary of the history, run `/compact`. If the old messages can be discarded for good, starting fresh with project memory retained is the job of `/clear`, which is irreversible.